A conference's slide-playback program needs an overnight rehearsal bot that enters a speaker's name, skips ahead twelve slides, and keeps a key pressed for eight seconds to fast-forward a clip. The developer wonders whether one keyboard routine can cover all three jobs.

Claude's `computer_toolset_20260801` computer use toolset splits them across three members, each with a `text` input. `type` enters a literal string at the current keyboard focus, which suits the name. `key` presses a key or a `+`-joined combination such as `"Return"`, `"ctrl+s"` or `"alt+Tab"`, and its optional `repeat` runs from 1 to 100 with a default of 1. `hold_key` keeps a key or combination down for `duration` seconds, up to 300.

If the program advances on Return, the skip is one call:

```json
{
  "type": "tool_use",
  "id": "toolu_...",
  "name": "key",
  "toolset_name": "computer",
  "input": { "text": "Return", "repeat": 12 }
}
```